**`event_delta` and `event_start`**

`event_delta`, like its companion `event_start`, is a live-preview event in Claude Managed Agents. Both are stream-only: they are delivered on `GET /v1/sessions/{id}/events/stream`, the Server-Sent Events endpoint. Persisted events come with `id`, `type` and an ISO 8601 `processed_at` timestamp. A preview event differs in that it carries only an `id`, and that `id` belongs to the event being previewed.